**A web restriction that holds in any environment**

Moving an agent from a `limited` cloud environment to an `unrestricted` one, or to a self-hosted sandbox, removes the environment's control over web search and web fetch in Claude Managed Agents (beta). Only the `limited` type applies its `allowed_hosts` list to those tools, and an empty list there leaves both with no page or result to return. A restriction that stays with the tools is their own allowlist. Set it on `web_search` and on `web_fetch` for every environment type; the field is `allowed_domains` (Java and PHP `allowedDomains`, C# and Go `AllowedDomains`).